After a reorganization, the operations lead of a design agency wants to erase an outdated blurb from the setup his team's Claude uses in Slack. He doesn't want to retype its name or its long guidance text, and he worries about wiping them by accident.

Update Bundle, a Claude Tag endpoint in the beta Organization API, handles this. A Bundle is the package attached to Slack channels or workspaces, and this call changes its name, description, or instructions:

```
POST /v1/organizations/claude_tag/bundles/{bundle_id}
```

The update is partial, so any field he leaves out stays unchanged. To clear `description` or `instructions`, he sends null or an empty string. This body removes only the description and leaves the name and instructions alone:

```json
{"description": null}
```

Sending `""` in place of null clears it as well.